Hours into a session, a genomics lab's agent gets `403` on every fetch and push. The developer rotates the Git token, suspecting lost permissions, and the refusals continue.

A likely cause on a self-hosted Claude Managed Agents server is the session's Git traffic allowance. `git.max_session_transfer_bytes` (`CMA_GIT__MAX_SESSION_TRANSFER_BYTES`) is the most Git traffic, in bytes, that one server carries for one session, with uploads and downloads added together. The default is `8589934592`, or 8 GiB. Once a session reaches it, the server refuses that session's next Git requests with a `403`.

The count isn't a lifetime total: it goes back to zero each time a sandbox picks up the session. If the lab's work really moves that much data, it can raise the value in the settings file, or set `0` to remove the limit. Any value other than `0` must be at least `1048576`.